**The `~/Claude/` folder**

`~/Claude/` is a folder in the user's home directory where Claude Desktop on third-party (3P) writes live artifacts, which are interactive pages, and the instructions of scheduled tasks. Legacy installs use `~/Documents/Claude/` for this. The folder is separate from the application-data directory: users can browse it directly, and it stays on the device when the application-data directory is deleted.